**Q: Does the user profile look any different for an EFS customer who purchases API access through us?**

Yes. On Claude Models on Google Cloud (Google managed), an Enterprise Frontier Safeguards (EFS, in beta) end customer who buys API access from your platform gets a profile created with `access_type` set to `passthrough`. The field is `accessType` in Java and PHP, and `AccessType` in C# and Go. In Python:

```python
client = anthropic.Anthropic()

profile = client.beta.user_profiles.create(
    name="Example Co",
    access_type="passthrough",
    policy_attestations={
        "efs_edc_20261119": {
            "type": "list",
            "eligibility_list_id": "elst_011CZkZEw1jJdr7oATSiWoB2",
        },
    },
    workspace_id="wrkspc_01JwQvzr7rXLA5AGx3HKfFUJ",
    betas=["platform-efs-attestation-2026-11-05"],
)
```

Substitute the ID of the Anthropic eligibility list you matched the customer against and your default workspace's ID.